A podcast network bills internal engineering time to individual shows. Its developer has the full text of each Claude Code conversation and now wants to attach two things: the project folder it ran in and what it cost.

Neither value is in the session transcripts that the Compliance API gives Claude Enterprise organizations. Local sessions (on users' machines) and remote sessions (in the cloud) both lack host and device metadata, such as terminal type and workspace paths, and both lack token usage and cost.

OpenTelemetry logging for Cowork and Claude Code supplies both kinds of data, streamed to an OTLP collector that the network runs after an admin configures the endpoint. If spending figures alone turn out to be enough, the Claude Enterprise Analytics API is a second place to get token usage and cost.